**My log scrubber and test stubs match on `X-Api-Key`**

*We redact `X-Api-Key` in request logs, and our fake server asserts on that header in tests. I assumed an SDK upgrade only affects network infrastructure. Can I leave my own code alone?*

No, your own code has to change too. On Claude API version `2026-10-21`, the Anthropic SDKs and the `ant` CLI send the key as `Authorization: Bearer <key>`. A log filter, a test stub, or middleware that reads `X-Api-Key` is looking at a header that no longer carries the key, so point each one at `Authorization`.

Proxies and gateways that read or set `X-Api-Key` need the same update. Where one of them can't be modified, the alternative is to have the client send the key in `X-Api-Key` itself.